# Team conventions: shell scripts that talk to the Claude API

These rules cover any bash script in our repository that sends requests to the Claude Messages API with cURL.

**Rule 1: have a reason to use raw HTTP.** Two reasons qualify. Either the developer specifically needs raw HTTP requests, or the project is written in a language for which no official SDK exists.

**Rule 2: take the key from the environment.** Setup is a single command, and scripts refer to the variable afterward:

```bash
export ANTHROPIC_API_KEY="your-api-key"
```

**Rule 3: use one endpoint and one set of headers.** Whether the reply comes back whole or as a stream, the URL is `https://api.anthropic.com/v1/messages`, the JSON body follows `-d`, and three headers are present. The second header is where the exported key ends up.

```bash
curl https://api.anthropic.com/v1/messages \
  -H "Content-Type: application/json" \
  -H "x-api-key: $ANTHROPIC_API_KEY" \
  -H "anthropic-version: 2026-10-21" \
  -d '{"model":"claude-opus-5-6","max_tokens":16000,"messages":[{"role":"user","content":"Hello"}]}'
```

**Rule 4: parse JSON with `jq`.** `jq` is a command-line tool that extracts fields from JSON. Reviewers reject scripts that dig values out of a response with `grep` or `sed`. Any character can appear inside a JSON string, so a regular expression that works on a short greeting will break once the text contains quotes, escape sequences or several lines. A filter such as `jq -r '.stop_reason'` addresses the field by name instead.